**Users still want to see what the agent is doing**

A chat window built for Claude Opus 4.8 or Claude Opus 5 shows the model's remarks between tool calls by printing `text` blocks. After a move to Claude Fable 5.2 those remarks arrive in a different block type, so the rendering code has to look at `thinking` blocks and print the ones that aren't empty. The request changes as well. Choose `"summarized"`, or the beta value `"updates"`, and assign it to `thinking.display`.